Null, not an empty collection, is what C# code finds when it asks an uncited text block of a Claude API response for its citations. Falling back to `[]` lets one loop handle cited and uncited blocks alike. The property in question is `TextBlock.Citations`, and the items it yields are `TextCitation` unions.

```csharp
int count = 0;
foreach (var block in response.Content)
{
    if (!block.TryPickText(out var text)) continue;
    foreach (var citation in text.Citations ?? []) count++;
}
Console.WriteLine(count);
```